**`SimpleSpanProcessor` around `LoggingSpanExporter`**

`SimpleSpanProcessor.create(...)` wraps `LoggingSpanExporter.create()` in the console tracing setup for the Anthropic Java SDK. The exporter prints each OpenTelemetry span to the console, and the processor that wraps it is what gets added to the tracer provider with `addSpanProcessor`. Register the finished provider before the first Claude API call that should be traced.

```java
var tracerProvider = SdkTracerProvider.builder()
    .addSpanProcessor(SimpleSpanProcessor.create(LoggingSpanExporter.create()))
    .build();
```